**`BotDelegate` in the Zoom plugin's Linux command-channel example**

`BotDelegate` is the sample delegate class in the Zoom Video SDK command-channel example for Linux, part of the partner-built Zoom plugin (`partner-built/zoom-plugin` in anthropics/knowledge-work-plugins). It derives from `IZoomVideoSDKDelegate`. Its constructor creates a `CommandHandler`, the example's wrapper around the command channel, and calls `SetMessageHandler` with a lambda. That lambda passes each sender and command string to the private `HandleCommand` method.

```cpp
BotDelegate(IZoomVideoSDK* sdk) {
    m_cmdHandler = new CommandHandler(sdk);

    m_cmdHandler->SetMessageHandler([this](IZoomVideoSDKUser* sender,
                                            const std::string& cmd) {
        HandleCommand(sender, cmd);
    });
}
```